To have vulnerabilities in Claude's code found and repaired during the coding session itself, rather than left for human reviewers on a pull request, install the Claude Code plugin named security-guidance. With it in place, Claude checks the changes it makes for common problems, including unsafe DOM APIs, injection, and unsafe deserialization, and fixes what turns up before the session's work becomes a PR. The checks happen automatically once the plugin is installed.